**Building alerts for preserved thinking on the Claude API. `model_binding_mismatch` and `prefix_binding_mismatch`: page on both?**

Alert on `prefix_binding_mismatch` only. Two checks run when a `thinking` block is replayed. The model check asks whether the current model reads blocks from the model that produced them, and a block it can't read is dropped, not rejected. After a mid-conversation model switch, the resulting `model_binding_mismatch` entries are expected and unbilled.

The prefix check asks whether the conversation before the block is unchanged. A `prefix_binding_mismatch` entry comes from that check and points to a problem in your harness. The `model` field isn't part of the conversation record, so a switch alone never fails the prefix check. Without the `thinking-binding-controls-2026-08-01` beta, the response has no `input_transformations` and drops are silent.